**Q: What does `--source` do in code-modernization's preflight?**

It links your code into the workspace at `legacy/$system`, where `$system` is the system's name. Given `--source <path>` (an absolute or relative directory), the `modernize-preflight` command tells Claude to check that the directory exists and is neither the filesystem root nor your home directory. Only if `legacy/$system` does not exist yet does Claude create the link:

```
mkdir -p legacy && ln -s <absolute path> legacy/$system
```

On Windows it makes a junction instead:

```
cmd /c mklink /J legacy\$system <absolute path>
```

When `legacy/$system` already exists and points somewhere else, Claude is told to say so and change nothing.